**Q: How is Claude supposed to work out a system's timezone in Claude for Manufacturing onboarding? Could it read it off the account settings and save me the question?**

It is told not to. The onboarding skill's `time-config.md` instructs Claude to ask, offering the plant's local zone as the likely answer without assuming it is correct. The caution exists because historians and cloud systems frequently record in UTC. A system's default setting is ruled out as evidence too: that setting reflects the zone the account was created in, which is not necessarily where the data was recorded. So for each export and live connector, the zone is something you declare in the interview.